Events from the Claude Messages API reach a Java program as `RawMessageStreamEvent` objects (package `com.anthropic.models.messages`), wrapped in a `StreamResponse` (package `com.anthropic.core.http`). The program declares that wrapper as the resource of a `try (...)` block and reads the events inside the block. In the Anthropic Java SDK, the method that produces the wrapper is `createStreaming` on `client.messages()`.

```java
try (StreamResponse<RawMessageStreamEvent> streamResponse = client.messages().createStreaming(params)) {
    streamResponse.stream()
        .flatMap(event -> event.contentBlockDelta().stream())
        .flatMap(deltaEvent -> deltaEvent.delta().text().stream())
        .forEach(textDelta -> System.out.print(textDelta.text()));
}
```